Linking to `https://clinicaltrials.gov` or to a company's front page counts as a bad citation in an asset-comps analysis. Claude is directed instead to the exact record: `https://clinicaltrials.gov/study/<NCT ID>` for a trial, `https://pubmed.ncbi.nlm.nih.gov/<PMID>/` for a PubMed entry, and the specific press release or presentation for company material. Where a PubMed ID exists, it is used in preference to a DOI redirect. These link-specificity rules belong to `asset-comps/references/04-writing-style.md`, the writing style guide in Anthropic's anthropics/life-sciences repository.